Getting a C# application onto a newer Claude API version is a matter of upgrading a package. The API version that requests use is determined by the client library's major version, which means a minor upgrade within the same major version leaves it where it was. The step that changes it is installing a new major version of the Anthropic C# SDK, the package named `Anthropic` on NuGet.